An engineer is writing flashcards for a course that teaches new hires Claude Platform. One draft card asks whether letting Claude decide for itself how long to reason is compatible with zero data retention (ZDR), and the answer side says only "yes."

The feature on the card is adaptive thinking, in which Claude determines for each request whether to think and how much, requested with `thinking: {"type": "adaptive"}`. A bare "yes" drops two details. Adaptive thinking is eligible for ZDR, and the endpoint that the eligibility applies to is `/v1/messages`. The eligibility also carries an exception: restrictions apply to Covered Models.

A corrected answer side reads: "Eligible for ZDR on `/v1/messages`; restrictions apply to Covered Models." A learner who sees that version knows that the choice of model can matter, in addition to the feature and the endpoint.